**Pruning a transcript: the idea behind context editing**

An agent that runs for many turns on the Claude API carries its history with it: the tool calls it made, the results that came back, and the thinking blocks it produced along the way. Much of that material is useful once. A directory listing fetched at turn three may have no bearing on turn sixty.

Context editing, a beta feature, addresses this by pruning. Stale tool results and thinking blocks are removed from the transcript, and nothing is written in their place. The structure of the conversation survives while the bulk shrinks, which makes the feature a good fit when old tool outputs are no longer relevant.

Two strategy types exist, both set in `context_management.edits` on requests made through `client.beta.messages.*` with beta `context-management-2025-06-27`:

- `clear_thinking_20251015` removes thinking blocks.
- `clear_tool_uses_20250919` removes old tool results. Adding the optional `clear_tool_inputs: true` widens it to the parameters of the `tool_use` blocks too. Claude Opus 5.6 and Claude Sonnet 5.6 receive no warning before tool results are cleared, so developers should test that these models save what they need to memory in time, or list the tool in `exclude_tools`.

A request that prunes thinking carries this fragment:

```json
{"context_management": {"edits": [{"type": "clear_thinking_20251015"}]}}
```

Compaction is a separate feature with a different mechanism: it summarizes, where context editing deletes. Compaction uses the type `compact_20260112` and the beta `compact-2026-01-12`, and neither identifier is part of context editing.